A theater's rehearsal-notes assistant holds one conversation per production, and these get long. The developer asked the Claude API to condense them by putting an edit object in the C# request, then noticed that the object's class name contains a date and wondered whether something else has to match it.

Something does. Compaction is a beta feature, and in the C# SDK it takes two settings on the same beta `MessageCreateParams` from `Anthropic.Models.Beta.Messages`. The edit class `BetaCompact20260112Edit` goes in `ContextManagement.Edits`. Its partner, the beta flag string `compact-2026-01-12`, goes in `Betas`.

```csharp
Betas = ["compact-2026-01-12"],
ContextManagement = new BetaContextManagementConfig
{
    Edits = [new BetaCompact20260112Edit()],
},
```

The date is written without hyphens in the class name and with hyphens in the flag. The finished request is sent with `client.Beta.Messages.Create`.